Sending a company name such as `acme-sales` where the Claude Enterprise Plugins API expects an organization ID produces `400`, since only a UUID or an `org_` ID is valid. A well-formed ID can still fail with `404`: the organization may sit outside the key's parent, or the API may be unavailable to it. A key unable to read linked organizations, such as a `read:plugins` key, also gets `404` for naming any organization but its own. Both codes concern the `organization_id` query parameter on `GET` requests.